**`bedrock-mantle` and `aws-external-anthropic`**

`bedrock-mantle` and `aws-external-anthropic` are the two service names used in AWS SigV4 signatures for Claude's beta count_tokens endpoint. The first belongs to Amazon Bedrock and the second to Claude Platform on AWS. In curl, the name is the last part of the `--aws-sigv4` value. Anthropic's examples differ in one header as well: the Claude Platform on AWS request sends `anthropic-workspace-id`, and the Bedrock request does not.

```bash
# Amazon Bedrock
--aws-sigv4 "aws:amz:$AWS_REGION:bedrock-mantle"

# Claude Platform on AWS
--aws-sigv4 "aws:amz:$AWS_REGION:aws-external-anthropic" \
-H "anthropic-workspace-id: $ANTHROPIC_AWS_WORKSPACE_ID"
```